**Pull request description: attach the product catalog to each agent session**

*Summary.* Our TypeScript service runs Claude Managed Agents (beta) sessions in a cloud environment. This change gives every session a copy of the catalog, so the agent can read it from disk.

*What the change does.* A session cannot reference a file until the Files API holds it, so the upload happens first. The `id` on the returned object becomes the `file_id` of a file resource, which is one entry in the session's `resources` array:

```ts
const file = await client.beta.files.upload({
  file: fs.createReadStream("catalog.csv"),
});

const session = await client.beta.sessions.create({
  agent: agent.id,
  environment_id: envId,
  resources: [
    { type: "file", file_id: file.id, mount_path: "/reference/catalog.csv" },
  ],
});
```

*Why `mount_path` is set.* The field is optional. Without it the catalog would appear as `/mnt/session/uploads/<file_id>`, a name that follows the upload's ID. With the absolute value above, the platform roots it under the uploads directory and creates the parent folder, which yields `/mnt/session/uploads/reference/catalog.csv`.

*Note for reviewers.* One comment on an earlier draft asked whether the upload must use `client.beta.files`. It does not: `client.files` handles upload and download as well. Our session-scoped list call is the one that goes through the `beta` namespace, and it does so only to carry the `managed-agents-2026-04-01` header.

*Not changed.* The direction of each directory stays as before. `/mnt/session/uploads/` carries read-only inputs from the host to the agent, and `/mnt/session/outputs/` carries agent-written files back, captured automatically by the Files API. That second directory exists only because we use a cloud sandbox; self-hosted sandboxes do not have it.